A waterfall in the style of an APM trace viewer or a browser network panel shows the steps inside a time range: each request, query, queue wait or retry attempt gets a row with its duration, ordered by start time and indented under the outer interval bracketing it. Placed below the cropped per-layer lanes, sharing their x-axis in a single PNG, it makes up a zoom of the claude-tag-oncall time chart. No more than four zooms are drawn; start-up and the single longest interval are always covered, and the rest go one per problem.